**Running 30 cases per round instead of 120**

A 120-case eval for a Claude API app is too expensive to repeat in full every round, and the user agrees to a smaller set. The baseline run decides which cases stay: they are ordered by how much their results varied across reps, and the top 30 (K = 30) are used while iterating. Afterward all 120 are run for the baseline and for the winner as confirmation. In eval hill-climbing this lever is known as trimming to the discriminating cases.